A career coach suspects her followers fall into different groups with different worries, but generic marketing checklists tell her nothing about her own people. Virale, ChatPlace's content agent for Instagram creators, keeps a memory for this. Anthropic's case study says it accumulates real data over time from audience conversations, automation interactions and content performance. The creator can ask, "research my audience, what are their main pain points?" and receive a structured breakdown by audience segment. That breakdown is derived from actual subscriber interactions, not templates. The result depends on history: the longer the account is connected, the more precise Virale's intelligence becomes.